**Q: I figured `Agent(model:*)` would catch every Agent call in Claude Code, since star means anything. Some calls slipped past it. Why?**

The wildcard matches values, and those calls probably had none. In a `Tool(param:value)` deny or ask rule, a parameter that the model omits is never matched, so `Agent(model:*)` doesn't match a call that leaves `model` unset.

On most tools, `*` in the value stands for any sequence of characters. `Agent(isolation:*)`, for instance, matches any explicit isolation value. A rule with no `*` must match the parameter's whole value, so a fragment isn't enough. Spacing is not your problem, because Claude Code ignores whitespace around the colon. To match all uses of a tool regardless of parameters, write only the tool name without parentheses.